The `403` code `compliance_configuration_restricted` blocks writes by HTTP method when its cause is a restricted compliance configuration, such as zero data retention. In that case the Claude Tag API (beta, Claude Enterprise organizations only) refuses every `POST` request, including one whose only effect is to clear a value. `DELETE` requests continue to be accepted. The same code has a second cause, a customer-managed encryption key. Either way, the Anthropic account team can tell you what your organization can change.